Managed Agents does not offer the browser and computer use SDK toolsets. These toolsets are beta classes in the Python and TypeScript SDKs that pass Claude's browser or desktop calls to a driver, which is the developer-supplied code that operates the browser or desktop. The API that supports them is the Messages API, on select models. A project that depends on these SDK classes therefore sends its requests through the Messages API.